Deploying a Zoom App serverlessly has a two-step reading path in the `zoom-apps-sdk` skill of the partner-built Zoom plugin. Developers begin with the Quick Start, a minimal Express plus SDK app that teaches the base pattern. They then move to a sample built on a Firebase pattern and hosted under Zoom's GitHub account: zoomapps-serverless-vuejs, at github.com/zoom/zoomapps-serverless-vuejs.